**`Metadata.builder()` doesn't seem to take extras the way `MessageCreateParams.builder()` does in my Java code. What are the method names for setting and reading one there?**

For a nested class in the Anthropic Java SDK, set the undocumented property with `putAdditionalProperty()` on the nested builder, and read it later with `_additionalProperties()` on the nested built object:

```java
import com.anthropic.core.JsonValue;
import com.anthropic.models.messages.Metadata;

Metadata metadata = Metadata.builder()
    .putAdditionalProperty("secretProperty", JsonValue.from("42"))
    .build();
```

Pass that object to `.metadata(...)` on the `MessageCreateParams` builder, and call `metadata._additionalProperties()` when you need the property again. The top-level params builder uses different names, `putAdditionalBodyProperty()` and `_additionalBodyProperties()`. Like every `putAdditional` method, `putAdditionalProperty()` should receive trusted input data only, for security reasons.